An energy-audit service raises an alert whenever one reply to a tool request fails to produce the final calculation. The alerts fire on healthy jobs, where Claude's script reads a building's meters floor by floor.

The service uses programmatic tool calling on the Claude API, in which code running in the `code_execution` tool calls the developer's client tools and pauses for their answers. The `code_execution` block gets its own result block only when that code completes, and completion can take more than one round of tool results.

A missing result after the first round is therefore expected. Each time a response brings new `tool_use` blocks, the service runs them, replies with a user message containing only the matching `tool_result` blocks, and passes back the `id` from the response's `container` field. It repeats this until the `code_execution` result block appears.